# Log walkthrough: a project cleanup script meets three 403s

A script removes obsolete projects in the new projects experience with the Claude Compliance API call `DELETE /v1/compliance/apps/projects/{project_id}`. These illustrative log lines record the status, `error.type` and `error.details.error_code` of three failures.

```text
A  403 permission_error  organization_requires_own_api_key
B  403 permission_error  organization_compliance_restricted
C  403 permission_error  (none)  "Your API key can delete this kind of..."
```

None of the three is about a missing scope. The script logs the error code because `DELETE /v1/compliance/apps/chats/files/{claude_file_id}` on one of the project's files can be refused in the same ways with differently worded messages.

**Line A.** The compliance settings of the project's organization let only a key created there delete it. Resend with a Compliance Access Key that covers only that organization.

**Line B.** One organization within the key's reach disallows deleting this kind of project through the Compliance API. The request deleted nothing and cannot say whether the project exists. Do not retry; if the content has to be deleted, contact your Anthropic representative.

**Line C.** The key deletes only in its own organization, and the project is not held there. The fix matches line A: a key covering only the project's organization. This limit applies to a Compliance Access Key created in claude.ai after June 2026, whereas keys from admin.claude.com and most older all-organization keys can delete anywhere under the parent organization.

Lines B and C need one more caution. Either response can arrive after an earlier call has already deleted the project, so the script must not record those projects as still present.